Messages API patterns, including multi-turn conversations, system prompts and stop reasons, are used in every Claude integration. That reach is why the Claude Platform quickstart names them as the next subject once a first Claude API call has succeeded. The suggested order is to learn these core patterns from the guide "Using the Messages API" first. Exploring the Models overview, the Features overview, the Client SDKs reference and the Authentication guide comes afterward, when the basics feel comfortable.